A choir director wants a tool inside Claude for combining her singers' recordings with a piano track. Before adding one, she wants to know who built it and whether anyone has checked that the maker is who they claim to be.

The plugin she is looking at is Song Generator, listed in the Claude marketplace. Its listing names MegaScenes as the maker and shows the developer tier as Verified. That label has a specific meaning: Verified plugins come from developers whose identity Anthropic has verified. The check concerns who the developer is, which is the question she started with.

To confirm this, she opens claude.com/marketplace/plugins/song-generator and reads two lines, "Made by MegaScenes" and the developer tier, Verified. The same listing has the Add to Claude link.